The Refusal responses reference describes what the Claude API returns when Claude declines a request. It defines the fields of a refusal, so code knows what it can read from one. It also documents timing, that is, when the refusal arrives. These two subjects, shape and arrival, are the starting point on Claude Platform for writing code that recognizes a refused request.